Sellers on Etsy who want to thank buyers or follow up on orders need to know who should hear from them next. In the Claude marketplace plugin Review Replies for Etsy, one skill identifies the buyers who are due a message, for example a shipping note, a review request or a thank-you, and provides wording that is ready to send. That skill is buyer-follow-ups.